# Which Python Agent SDK session function should you call?

The Python Agent SDK (`claude_agent_sdk`) has several synchronous functions for working with past sessions. The choice depends on what you already hold and what you want back.

**You have no session ID and need to browse.** Use `list_sessions()`. It gives you `SDKSessionInfo` metadata objects, each with `session_id`, `summary` and `last_modified`, plus seven properties that may be `None`: `custom_title`, `first_prompt`, `tag`, `cwd`, `git_branch`, `file_size` and `created_at`.

**You saved an ID from a previous run and want its metadata.** Use `get_session_info()`. It looks up one session by UUID and avoids a scan of the full project directory. The result is the same `SDKSessionInfo` type, or `None` when no such session is found.

**You want the conversation itself.** Use `get_session_messages()`, which returns a list of `SessionMessage` objects from a past session. Cap the count with `limit` and skip from the beginning with `offset`.

**You want to change the title.** Use `rename_session()`. It appends a custom-title entry and returns `None`. Calling it again is safe, because the latest title wins.

The three functions that take an ID have these signatures:

```python
def get_session_info(
    session_id: str,
    directory: str | None = None,
) -> SDKSessionInfo | None

def get_session_messages(
    session_id: str,
    directory: str | None = None,
    limit: int | None = None,
    offset: int = 0
) -> list[SessionMessage]

def rename_session(
    session_id: str,
    title: str,
    directory: str | None = None,
) -> None
```

In all three, `directory` names the project directory to look in, and leaving it out searches all projects.